The Zoom Meeting SDK for Linux is described by the Zoom plugin's Meeting SDK skill, `build-zoom-meeting-sdk-app`, as the SDK for C++ headless bots with raw media access, documented in `linux/linux.md`. The same skill describes the Windows SDK as the one for C++ desktop applications with raw media access, documented in `windows/SKILL.md`. Both entries share the C++ language and raw media access and differ in the kind of program they target.